**Risk register: workload authorization grants on a self-hosted Claude Managed Agents server**

Feature under review: workload authorization grants (beta), in which the server signs a short-lived JWT for an agent and trades it at an authorization server for an OAuth access token to call an MCP server.

| Risk | Who can trigger it | Response |
|---|---|---|
| An agent requests more scope than intended | By default, any caller with a role on the server, because such callers can create agents and vaults and so pick the scope | Treat the authorization server as the place where limits are set |
| An unintended agent is admitted | Other agents, when an authorization server rule is wider than one agent | Review how wide each rule is |
| MCP requests reach an unintended path | Anyone who can save an agent or start a session | Never allow a port where a service trusts requests from your network |
| A token is reused, passed on or written into a tool result that joins the session history | The MCP server that received it | List only MCP servers whose operator you trust |
| An agent is impersonated | Whoever holds the signing key, who can sign as any agent | Get every authorization server to drop a leaked key, which works until they all do |

**Note on row three.** The `urls` list under `agent_identity.wag.authorization_servers` is no mitigation, because requests can go to any path on allowed hosts and ports whatever it contains. Before hosts are allowed, the authorization server's owner and the MCP server's owner must each confirm that no port needed for grants has a service that trusts your network. A missing confirmation from either owner ends the setup.

**Note on row five.** The issuer and signing key, configured under `agent_identity`, must not be used by any other deployment.